**`next_page` marks the end of the user preferences list**

`next_page` is the pagination token returned by the Claude Compliance API user preferences endpoint, `GET /v1/compliance/organizations/{org_uuid}/user_preferences` (beta, Claude Enterprise only). Keep requesting pages until it is `null`, the same point at which `has_more` is `false`. The number of results is not a stopping signal: a page may contain fewer items than `limit`, or no items, while more pages remain.